A book publisher's developer wants the upload screener for Claude to judge manuscripts by their classification tag and nothing more. Receiving chapters of extracted text is unnecessary for that job.

On Claude Enterprise, Inference hooks can work this way with **Check files** (beta) on and two other switches off. **Send file content** is off by default, so file frames hold no bytes or text. **Check prompts and tool calls** is on by default and has to be turned off, because a prompt frame can hold text extracted from an allowed file.

The tradeoff is coverage. The AI security server then gets no members' prompts, no tool calls and no text that an app puts in a message, so it checks none of them. Organizations on a HIPAA-ready Enterprise plan, and a few other organization types, can't use the file settings or turn that switch off.